A consultant advises investment businesses of very different shapes, from a trading shop to a firm that manages money for families. Before a week of client meetings he wants to know whether one reference covers them all. Anthropic's guide "The AI Investment Firm" does this on its page "Key implementations by strategy," which lists where to start with Claude for nine kinds of firm: fundamental long/short and multi-manager; quantitative and systematic; market making and high-frequency trading; digital assets; event contracts; private equity; private credit; venture and growth; and wealth management and financial advisors. Each of the nine gets two entries, a place to start with Claude and the processes distinctive to that strategy. The consultant can match each client to its category and bring the relevant pair to the meeting.